**My Claude Code marketplace lists a plugin that lives in a separate git repo. Can I lock the entry to a particular point in that repo?**

Yes. In `marketplace.json`, a plugin entry's `source` tells Claude Code where to fetch the plugin, and a git-based source can be pinned to a `ref` or a `sha`. Source types that fetch from git include `github`, for a plugin that is a GitHub repository of its own, `git-subdir`, for a subdirectory of another repository such as a monorepo, and `url`, for a git repository on any host. Claude Code first fetches a remote source when the plugin is installed, so test your entry with `claude plugin install` on your own machine before sharing the marketplace.